**Fetch calls erroring while the session continues**

A Claude Managed Agents session can keep going even though every attempt to fetch a page hands the agent an error result. One cause lies outside the agent's configuration: an administrator has switched off web fetch for the organization. That control applies to `web_fetch` in sessions and sits among the web fetch settings on the Claude Console's Capabilities page. The beta header for Managed Agents is `managed-agents-2026-04-01`.